**I'm running an onboarding session for engineers who've never let Claude call functions. What are the core habits I should put on the whiteboard?**

Six practices cover effective tool use with the Claude API, where a tool is a function that you define for Claude to call:

1. Provide detailed descriptions, because Claude relies heavily on them to understand when and how to use a tool.
2. Use specific tool names; `get_current_weather` is better than `weather`.
3. Always validate tool inputs before execution.
4. Handle errors gracefully, returning informative messages so that Claude can adapt.
5. Limit the tool count and keep the set focused, since too many tools can confuse the model.
6. Test tool interactions, verifying that Claude uses the tools correctly in various scenarios.